A hospital foundation wants only its grants and communications teams to reach Claude through their Google accounts. Noor has finished connecting the two systems, and she needs to choose who gets in and prove that it works before announcing it.

With Google Workspace single sign-on (SSO) for Claude, offered on Team plans, Enterprise plans, and Console organizations with a parent organization, access is assigned in the Claude SAML app. Noor opens the app's settings in the Google Admin console, clicks "User access," enables the app for the relevant Organizational Units or groups, and clicks "Save."

Verification has two parts. If SCIM provisioning is enabled (Enterprise plans and eligible Console organizations only), she checks that provisioned people show up in the Claude organization's member list. She also has a test user log in via SSO and confirm that they land in the organization's workspace.